**I'm new to dynamic workflows in Claude Code. Can I see what an individual agent was told to do and what it actually did?**

Yes. Run `/workflows`, open the run's progress view, and drill from a phase into the agent you care about. The agent detail lists the prompt that the agent received, its recent tool calls, and its result. Every call is shown with its state, for example still running or failed. If the agent maintains its own task list, that list appears as well, with the status of each task.

For more, press `Enter` to expand the detail. In expanded form the prompt and the result are displayed in full, and each listed tool call shows its input along with the start of its result. `Enter` also collapses the detail again.